# Architecture memo: running Claude Fable 5.1 on more than one platform

**To:** the infrastructure group
**Subject:** features to verify per platform before sharing one client library

Claude Fable 5.1 launched on September 1, 2026 on the Claude API, Claude in Amazon Bedrock, Claude Platform on AWS, Claude Models on Google Cloud (Google managed), and Claude in Microsoft Foundry. Three of the announcements around the launch named specific platforms, so the library should not assume identical behavior everywhere.

**Per-message effort.** This beta changes effort for later turns of a conversation and preserves the prompt cache. The caller adds a `role: "system"` message with `output_config.effort` inside `messages` and includes the `mid-conversation-output-config-2026-07-01` header. It opened on the Claude API on September 1, 2026 for Claude Fable 5.1, Claude Mythos 5.1, and Claude Opus 5. Google Cloud followed on September 3, 2026, for the same three models and with the same header. Enable it by platform and by model.

**The check on replayed thinking.** On Claude Fable 5.1, the API began verifying that nothing ahead of a replayed thinking block (a block of earlier reasoning sent back in the history) had changed. An edit to `system`, `tools`, or an earlier message leads to a 400 error for accounts that are new on or after August 31, 2026. On Amazon Bedrock and Claude Models on Google Cloud (Google managed), the date that counts is the account's first use of any Claude model there. Record that date for each of those two platforms, and write the library so that it never edits content ahead of a thinking block.

**Content marking.** Text from Claude Fable 5.1 and Claude Mythos 5.1 carries Anthropic's text watermark. C2PA Content Credentials apply to supported image, video, and audio files that Claude produces with the code execution tool, when they are retrieved through the Files API on the Claude API. No request or response code changes are needed.